# Questions about a follow-up review and its output

These answers concern the scheduled repository reviewer in the Claude Cookbook (published August 26, 2026), built on the Python Claude Agent SDK. A follow-up is a run that resumes the previous run's session.

**What does a follow-up reply contain that the baseline reply does not?** Three more required properties: `previous_review_id`, a string, plus `previous_finding_ids` and `resolved`, each an array of strings. The first two point back at the earlier review, and `resolved` lists earlier finding ids that no longer apply. With those three held in `CONTINUITY_PROPERTIES`, the schema extends the baseline one:

```python
FOLLOW_UP_REVIEW_SCHEMA = FIRST_REVIEW_SCHEMA | {
    "properties": FIRST_REVIEW_SCHEMA["properties"] | CONTINUITY_PROPERTIES,
    "required": [*FIRST_REVIEW_SCHEMA["required"], *CONTINUITY_PROPERTIES.keys()],
}
```

**Does a follow-up get the same allowance as the baseline?** It gets less. The first run is capped at 20 turns and $0.25, and follow-ups at 14 turns and $0.20, through `max_turns` and `max_budget_usd`.

**Why does the reply need checking?** The reviewer's tools are restricted to `Read`, `Glob` and `Grep`. With no shell and no network tool, the session is better protected against prompt injection, and the reply is the only place that content it reads can go. That makes the reply the thing to check, and it means `review.log` should be handled like the repository itself.

**Can a long or multi-line finding break a log that is grepped?** The recipe prevents this with a helper named `clip()`, applied before logging. It swaps unprintable characters for spaces, collapses whitespace, and truncates at 400 characters, appending `...` when it cuts. Each field then occupies one bounded log line.